**Q: Our federation issuer has a value in `jwks_polling_disabled_at`, and nobody on my team remembers switching anything off. I'm guessing Anthropic stopped fetching our keys because the fetches kept failing. Am I on the right track?**

You are. In the Anthropic Terraform provider's `anthropic_federation_issuer` data source, a set `jwks_polling_disabled_at` means that Anthropic's JWKS poller has paused polling for that issuer after repeated fetch failures. JWKS is the JSON Web Key Set, the signing keys used to verify signatures on your identity provider's tokens.

The attribute is a read-only String. For more detail, the same data source's `poll_status.consecutive_failures` counts the consecutive fetch failures since the last success.